Before acting on conversion numbers from Meta or TikTok campaigns, an advertiser may want confirmation that those numbers are real. A conversion-tracking audit serves that purpose, and Adspirer Social Ads offers one. According to the agent's Claude marketplace listing, the audit extends across the TikTok Pixel, the Meta Pixel and the Conversions API.